The `Location` header returned by the Claude Desktop `.pkg` download link contains the version number of the macOS package that the link currently serves. To read it, send a `GET` request to the link and don't follow the redirect:

```
GET https://claude.ai/api/desktop/darwin/universal/pkg/latest/redirect
```

In a third-party (3P) deployment, this check is the first step of deploying the `.pkg` over an earlier install on a Mac.